**MindMeister in the Claude marketplace**

MindMeister is a mind map tool that appears in the Claude marketplace as a plugin. Its listing summarizes the purpose in one line: "Build, search, and edit mind maps in Claude." In its own description, MindMeister presents itself as a simple tool for exploring ideas and visualizing information, one in which maps can be made, stored and shared. The company also says that it has been trusted by millions since 2007.

The link between the two products is the MindMeister MCP server, the component that connects a user's MindMeister workspace to their AI assistant. Authorization comes first. The assistant can work with the workspace only once it has been authorized, and the abilities below all depend on that step.

One ability is making new maps. An authorized assistant can build a mind map from a prompt, taking a topic, an outline or a brain dump and turning it into a structured visual map. It can also convert documents and notes: the user uploads a file or pastes an outline, and the assistant produces an organized map from that material.

A second ability runs in the opposite direction. The assistant can search the maps that a user already has and summarize them, so that their content can be brought into a conversation. Material therefore moves both ways through the MindMeister MCP server, from a conversation into a new map and from a stored map back into a conversation.